Dana runs a small agency that looks after the websites of six local businesses, and she wants help checking how each of them shows up in search, including the answers that AI assistants give. She wonders whether there is something she can add to Claude for this work across all six clients. Seo Pop is a plugin listed in the Claude marketplace at claude.com/marketplace/plugins/seo-pop, and it describes itself as "SEO and AI search for one site or many." SEO means search engine optimization, the work of helping pages rank in search results. Because the plugin is meant for a single site or for several, it fits both a solo owner and an agency like Dana's. She installs it through the "Add to Claude" button on the listing, which opens in a new tab.